# How to Create and Ship a Local Claude Code Plugin (2.1.154 and 2.1.157 Features)

These steps use plugin and MCP (Model Context Protocol) features that Claude Code added in versions 2.1.154 and 2.1.157.

**1. Scaffold the plugin.** Version 2.1.157 added a command that creates a new plugin in `.claude/skills`:

```bash
claude plugin init <name>
```

From that version on, plugins in `.claude/skills` directories load automatically, with no marketplace required.

**2. Decide whether it starts switched off.** Since 2.1.154, a plugin can declare `defaultEnabled: false` in its `plugin.json` or in a marketplace entry. Users then turn it on through `/plugin` or with `claude plugin enable`. One exception applies: a plugin that is a dependency of an enabled plugin is still enabled automatically.

**3. Find plugins from inside a session.** Arguments to `/plugin` autocomplete as of 2.1.157, covering subcommands, installed plugin names and plugins from known marketplaces. The Discover tab of `/plugin`, since 2.1.154, pins plugins whose relevance signals match the current directory and marks them "suggested for this directory".

**4. Check any MCP servers you work with.** A stdio MCP server runs as a subprocess, and 2.1.154 began placing two variables in its environment: `CLAUDE_CODE_SESSION_ID` and `CLAUDECODE=1`. To inspect servers, run:

```bash
claude mcp list
```

In 2.1.154, both `claude mcp list` and `claude mcp get` started showing an unapproved `.mcp.json` server as `⏸ Pending approval`. Earlier versions auto-approved and connected to such a server when the output was piped.